**Q: Our team lead asked for a dashboard of the hill-climb results. My plan is to overwrite `report.html` with a fancier custom version. Any objection?**

Yes: leave `report.html` as the builder wrote it. In the claude-api skill's `/claude-api hillclimb` workflow, anything the report doesn't show goes on an extra page that sits beside `report.html` and never takes its place. With the lite report, typical requests are a chart, the diff displayed on the page, or a dashboard like yours.

For how to build such a page, see "Pages beyond `report.html`" in `shared/evals/report/SCHEMA.md`. These pages are made on request: the workflow has Claude build one when you ask for it and not offer one unprompted.